**Q: I run paid social for a small shop and keep hopping between ad managers. Is there a Claude plugin that handles several social ad platforms in one place?**

Windsor.ai for Social Ads is built for that. It is a plugin in the Claude marketplace, made by Windsor.ai, and it lets you create, change and report on paid social campaigns from Claude, with the work going through Windsor.ai. It covers five ad platforms: Meta Ads (which takes in both Facebook and Instagram), TikTok Ads, LinkedIn Ads, Pinterest Ads and Snapchat Ads. The plugin is more than a reporting tool, since creating and changing campaigns are part of its stated scope alongside reporting on them.